**Q: Our sales folks run NDA triage themselves and then never know what to do with the result. Can the claude-for-legal commercial-legal plugin tell them the next step every time?**

It can, through a question in the plugin's cold-start interview, the setup conversation that learns how your team works. The interview asks what you want someone to do with the output once they finish an NDA triage. The examples it offers are emailing the output and the NDA to a team inbox, submitting to the NDA workflow in your CLM (contract lifecycle management system), or forwarding to a contracts manager. Whatever you answer is added as a standing instruction appended to every NDA review.